**MCP URL prompts and `bareElicitationCapability`**

URL prompts from MCP servers came to Claude Code in version 2.1.287, released October 1, 2026. They apply to servers on the 2025-11-25 protocol, which can use them to have the user sign in, for example. `bareElicitationCapability` is the remedy for a possible side effect: if a server no longer connects after this update, add the following to that server's MCP config entry.

```json
"bareElicitationCapability": true
```